# Case study: attributing a scripted Claude Code run

A developer at an Enterprise organization that is eligible for Project tags runs a script that calls `claude -p` once and exits. Their administrator has deployed an organization default for usage reports, a setting that Claude Code supports from v2.1.305:

```json managed-settings.json
{
  "attributionProjectPolicy": {
    "default": "0189c4f2-7d3a-7b1e-9c5d-2f6a8b0e1d34"
  }
}
```

The `default` string is a claude.ai Project's UUID or ID. Claude Code sends it whenever no earlier source supplies a valid Project, under the same conditions that govern `attributionProject`: a claude.ai account sign-in, direct use of the Anthropic API, a session that isn't a cloud session, and `CLAUDE_CODE_ATTRIBUTION_HEADER` not set to `0`. With nothing else configured, the script's usage goes to this default.

The developer wants the run counted under their team's Project, so they set an environment variable to its ID before launch:

```bash
export CLAUDE_CODE_ATTRIBUTION_PROJECT=4b1d7e2a-9c3f-4e8a-b6d1-2f5a7c9e0b13
claude -p "Summarize the failing tests"
```

The same variable is how a Project gets applied to teammates in split panes.

The script prints no line naming the Project, and that is expected, since `claude -p` and SDK runs never show one. A missing line means something only in an interactive session, where it indicates that the session can't send a Project or that nothing names one. In that case the developer would check the Claude Code version, go through the sending conditions, and make sure that at least one source holds a value that isn't empty.